Every time a developer at a property-listing startup changes one line of the prompt that writes apartment descriptions, she edits a script, reruns it from the terminal, and scrolls through the output. A dozen small wording experiments eat her afternoon.

The Claude Console is built for this stage of work. It lives at https://platform.claude.com/ and lets developers craft and test prompts directly in the browser. She can open that address, write the listing prompt there, try it, and revise the wording in the browser instead of rerunning her script for each change. Once the prompt produces descriptions she likes, she copies the text into her application.

The Console is distinct from claude.ai (https://claude.ai), which is the destination for people who want to chat with Claude.